**Minimal TypeScript request with context editing enabled on Claude? Just want something to paste.**

This request to `claude-opus-5-6` enables context editing, a beta feature of the Claude API, with the Anthropic TypeScript SDK:

```typescript
const client = new Anthropic();
const response = await client.beta.messages.create({
  model: "claude-opus-5-6",
  max_tokens: 1024,
  messages: [{ role: "user", content: "Hello, Claude" }],
  betas: ["context-management-2025-06-27"]
});
```

Two details set it apart from an ordinary request. The call goes through the client's `beta` property, as `client.beta.messages.create()`. The `betas` array holds the feature's beta header, `context-management-2025-06-27`, whose name says "management" although the feature is called context editing. With no `apiKey` option given, the client reads the key from the `ANTHROPIC_API_KEY` environment variable by default.